Anyone studying Claude on Vertex AI who wants lessons about prompt caching and its rules will find them grouped with three other capabilities: extended thinking, image support and citations. Claude Academy teaches extended thinking first, then image support and citations, and reaches caching afterward. The grouping is the sixth section of the course "Claude with Google Cloud's Vertex AI" and is called "Features of Claude".